# Troubleshooting: Claude Code gave a wrong or invented answer

**Symptom.** Claude Code produced code that fails, or its answer describes things that aren't in your project.

**Likely cause.** This is usually a context problem rather than a model problem. A more elaborate prompt is less effective than supplying the relevant material.

**Fix 1: point to the code.** Use an @-reference, which is `@` plus a path. The `@file` form names a single file, and the `@directory/` form names a folder.

```text
Why does @src/auth/session.py reject valid tokens? Related code is in @src/auth/
```

Error messages and log output can be pasted straight into the prompt as well.

**Fix 2: return the failure itself.** When a result is incorrect, resist rephrasing the request. Copy the failing test or the stack trace into the conversation and ask Claude to address that particular failure.

```text
Your change produced this stack trace. Address this specific failure:
KeyError: 'expires_at'
  File "src/auth/session.py", line 42, in validate
```

**Fix 3: teach it the repository.** If results break your conventions or touch folders that should stay as they are, run `/init`. The command generates a `CLAUDE.md` file, the place where Claude Code learns about your repository. Extend it with your conventions, your test commands, and the directories that should not be modified.

**Confirm the fix.** Re-run the original prompt with proper @-context and compare the two results. The same check is a useful demonstration for a colleague who says, "I tried it once and it hallucinated."